An in-house legal team that answers common inquiries from templates also needs a way to catch the cases where a template is the wrong tool. Anthropic's Legal Productivity Plugin, found in the GitHub repository anthropics/knowledge-work-plugins, covers both needs with one command, `/legal-response [inquiry-type]`, which runs the legal-response skill. Drafts come from the configured templates, and escalation checks flag situations that shouldn't use one. By the skill's own warning, this is workflow assistance and not legal advice, so a qualified legal professional should review each response before sending, with regulated communications singled out for particular care.